**Owner and Primary Owner: who assigns grants in Claude Enterprise**

Owner and Primary Owner are the only roles in a Claude Enterprise organization that can assign grants to custom roles. A grant is a program that Anthropic issues to the organization after approving it for a verification program. A user who finds the grant checkboxes grey in the role editor, with the hover text "Only organization owners can change which grants this role has.", needs to ask someone who holds one of these two roles.